Finding the primary thread among the listed threads of a Claude Managed Agents (beta) session means looking for the entry without a parent: its `parent_thread_id` is `null`, which Python shows as `None` and Go as an empty string. Anything else in the list is a child thread. To pick out threads that a workflow run created, check `workflow_run_id`, which has a value only on those.